Scripted case-set checks, the first tier in auditing an eval for a Claude API application, cover the structure of the data as well as its statistics. The script tests whether each case is valid against the schema, counts missing fields and flags rows that are obviously malformed. These checks are cheap and exhaustive: every case is examined. They expose skew, duplicates, truncation and broken rows regardless of how large the set is.